**A teammate told me that Anthropic's customer-escalation skill only treats something as a pattern once ten customers have reported it. Is that the threshold?**

No, the number is lower. The customer-escalation skill in Anthropic's customer-support plugin lists the same issue reported by 3 or more customers as a Pattern trigger. Two other Pattern triggers need no customer count: a recurring issue that was supposedly fixed, and severity that increases over time. An issue can also qualify under the separate Time category, which applies when it has been open beyond its SLA (service level agreement), when the customer has been waiting unreasonably long, or when normal support channels aren't progressing.